**What does prefetch do in desk_agent's first_turn? Also, what does call_tool give back when the model sends bad arguments?**

These are the two signatures in desk_agent, the auto-claims eval behind the Claude Cookbooks latency cookbook:

```python
first_turn(item, *, prefetch=False, big_pages=False)
call_tool(item, name, args, *, big_pages=False)
```

`first_turn` builds the first user message for a task. Turning on `prefetch` adds the claim record to that message, and when the task is a quote it adds page 1 of the estimate as well. `call_tool` returns a simulated tool's result as a string. On bad input, that string begins with `"ERROR: "`.